**`src/sentry-login.ts`**

`src/sentry-login.ts` is the Sentry OAuth login helper in the Sentry autofix quickstart for Claude Managed Agents, run with:

```bash
npm run sentry-login
```

It carries out MCP OAuth, which here means discovery, dynamic registration and PKCE, and stores the result in a vault credential of type `mcp_oauth`. Once the credential is stored, it runs a validation probe and prints `credential: validation status <status>`. Sessions started by a webhook use this credential to reach Sentry's MCP server.